A cloud administrator is setting up infrastructure for an offering that Anthropic approved at the Defense Access tier. His first idea is to reuse the company's existing account and a long-lived key, and he wants a quick list to check that plan against.

The Anthropic Cyber Defender Program Requirements (version 1.0, effective November 16, 2026) include an access tier summary. For Defense Access it lists:

- Defense Access only
- A separate workspace or cloud account
- Data retention on (if exempt, a pen test before general availability)
- Short-lived credentials
- Vulnerability management
- Misuse logging and monitoring
- A fallback if model access is suspended

His plan misses two items, so he creates a separate workspace or cloud account and switches to short-lived credentials. The list is only a summary, and the full requirements still apply, including details such as keeping Constrained Offering logs for at least 90 days.